The Admin API on Claude Platform can be used to manage Developer API keys. These keys are the secrets that let code call Claude; they can be created in the Claude Console with **Create key**, and the SDK and the CLI read them from the `ANTHROPIC_API_KEY` environment variable. Key management is therefore a task for which the Admin API is an available tool.